**Q: The disk on our reviewer host filled up and the log says `SESSION-STATE-NOT-SAVED` with exit 1. I was about to throw out the findings and rerun. Right call?**

Keep the findings and skip the rerun. The Claude Cookbook's `scheduled_review.py`, a Python Claude Agent SDK reviewer, prints that marker when the review completed but its state could not be written, most often on a full or read-only disk. Everything reported above the marker is valid. What needs fixing is the disk.

The line that follows tells you how the next cycle will behave:

- `SESSION-FILE-CLEARED`: the next run rebuilds cold, doing a full baseline review.
- `SESSION-FILE-STALE`: the next run resumes the previous session.

Keep an alert on `SESSION-STATE-NOT-SAVED` so that the disk problem gets noticed.